**Runbook: Gates to Pass Before Paying for Eval Runs**

*Scope.* This runbook covers any eval used to compare models, prompts or configurations on the Claude API, whether for a single full run or for a hillclimb (repeated rounds of changing a system to raise its eval score).

*Gate 0: it executes.* Run a few cases from start to finish, or produce a recent results file. Stop here if neither is possible. Quality debates surprisingly often concern code that does not currently run.

*Gate 1: origin.* One health checklist covers both situations.
- Written in-house now: the runner, grader and cases are expected to satisfy every item from the start, without waiting for a reviewer to flag gaps.
- Brought in from elsewhere: verify it against the items before any work depends on it.

*Gate 2: five answers.* Record an answer for each group of checks.

| Group | Question |
|---|---|
| Task design | Are the cases right? |
| Harness design | Is the scaffolding right? |
| Metrics hygiene | Are cost and latency measured correctly? |
| Grader design | Is the scoring right? |
| Can it detect the change you're after | Is there enough signal for the decision? |

*Gate 3: repeat at two moments.* Go through the checklist once more before the first full paid pass, and again before round 1 of a hillclimb. The second repeat matters because climbing on a broken eval compounds its misdirection: the rounds "improve" an artifact, and nothing shippable comes out.

*Time budget.* Weigh the audit against the alternative. An hour spent on it up front routinely prevents days of pursuing differences that are not real.